# Progression Calls and the Misconception Call Compared

Anthropic's `k12-check-for-understanding` skill (repository anthropics/k12-teacher-skills) writes a short math check plus a teacher guide that routes each response to a next step. Two kinds of Learning Commons Knowledge Graph lookup support that routing when the connector is available. Both take the `caseIdentifierUUID` stored when the standard was resolved.

```
find_standards_progression_from_standard(caseIdentifierUUID, direction="backward")
find_standards_progression_from_standard(caseIdentifierUUID, direction="forward")
find_misconceptions_for_standard(caseIdentifierUUID, subject="Mathematics")
```

| | Progression | Misconceptions |
|---|---|---|
| Calls | Two, backward and forward, both required | One, with `subject="Mathematics"` |
| Returns | Results carrying the coherence map | Research-grounded student errors and instructional guidance |
| Main use | Grounding each prior-grade versus on-grade route | Designing distractors and naming follow-up work |

On the progression side, the skill relies on the coherence map rather than the list of codes to ground its routes. Claude is told to pull out three things. Prerequisite understanding is what a student must already have, and the specific prior standard codes are kept because the guide sends prerequisite-gap responses to a named one. The unique demand is what a student learns at this grade, something they did not know before and will not yet formalize later. The on-grade versus off-grade error line sorts errors into prerequisite gaps and on-grade confusions, and it is decided at this stage, not at write-up time.

The misconception results split into two jobs. Errors drive the distractors, the wrong answer choices in each item. Guidance makes a next step concrete, turning "revisit prior-grade content" into a named sub-skill or task type.